# How to Prepare Before Connecting Claude to New Relic

The New Relic connector, found in the Claude marketplace, lets a user query observability data, triage incidents and analyze telemetry from inside Claude. It works on live data from production systems and accepts questions in plain English. The following checks cover what has to be in place on the New Relic side first.

1. **Have a New Relic account.** An account is the basic requirement, and someone without one needs to sign up.
2. **Confirm that MCP access is enabled.** This setting lives in the organization's feature control manager in New Relic. It is on by default, so the step is a matter of verifying that it is still enabled.
3. **Check the user role.** The New Relic user who connects needs a role with MCP read permission. This is a separate condition from the organization-level setting, and both apply.
4. **Decide whether the AI analysis tools are needed.** Those tools require New Relic's Advanced Compute add-on.
5. **Add the connector.** The marketplace listing offers an "Add to Claude" link.

## What to expect afterward

Claude's view of New Relic matches that of the connected user. Only the accounts and data that this user can access are visible to Claude, so the choice of user determines the scope of any investigation. The connector is also read-only, which means that Claude queries and analyzes New Relic data but does not modify it.